Coverage of Inference hooks file checks (Claude Enterprise beta) includes Claude Desktop and the mobile apps. The organization's AI security server can allow or deny files that a member attaches in a project or in a chat, including a chat in the unified Claude experience, and files attached from a connector that are stored as files, such as images. A plain text or code file that the app reads itself is an exception. The new version of projects isn't checked, or isn't always checked, and an upload type not listed as covered might not be checked.